**Q: A colleague told me the inline comment filtering in Claude Code Action can be switched off completely with a single setting on the action. Is she right?**

She is. Setting `classify_inline_comments: 'false'` on Claude Code Action disables the classification of inline comments entirely:

```yaml
- uses: anthropics/claude-code-action@v1
  with:
    anthropic_api_key: ${{ secrets.ANTHROPIC_API_KEY }}
    classify_inline_comments: 'false'
```

Classification is the step that examines comments created by `mcp__github_inline_comment__create_inline_comment` without `confirmed: true`. It runs after the session ends, posts real review comments and filters out test or probe comments. Its purpose is to prevent subagent test comments from reaching pull requests, and that filter is what the setting turns off.